Hundreds of campsites, one note each: a campground-reservation app's agent keeps details such as shade and trailer length. Only the note for site 42 looks wrong, yet the developer's debugging output prints changes for every site.

His Python script lists the memory versions of a whole Claude Managed Agents memory store (public beta). A memory version is the immutable snapshot created by each mutation of a memory, and a memory is one text file with a `mem_...` ID. Passing `memory_id=mem.id` limits the listing to that one memory's history, and a `for` loop over the result can read each version's `v.id` and `v.operation`:

```python
for v in client.beta.memory_stores.memory_versions.list(store.id, memory_id=mem.id):
    print(f"{v.id}: {v.operation}")
```

The store ID is the positional argument. Versions print newest first, with `operation` values of `"created"`, `"modified"` or `"deleted"`.